Gluing JSON strings together by hand is how Mirela's C# app for a tile showroom currently asks for product blurbs, and a stray quotation mark breaks it weekly.

The Anthropic C# SDK lets her describe a Messages API request as an object instead. She awaits `client.Messages.Create` and hands it a `MessageCreateParams` with three properties set. In the Claude API quickstart, `Model` is `Model.ClaudeOpus5_6`, `MaxTokens` is `1000`, and `Messages` is a bracketed list with a single `UserMessageParam` in it. That item's `Content` is the question as a string.

```csharp
using Anthropic;
using Anthropic.Models.Messages;

var client = new AnthropicClient();

var message = await client.Messages.Create(new MessageCreateParams
{
    Model = Model.ClaudeOpus5_6,
    MaxTokens = 1000,
    Messages =
    [
        new UserMessageParam
        {
            Content = "Describe a matte green subway tile in two sentences.",
        },
    ],
});
```

After the `await`, `message` holds Claude's reply.